"Your credit balance is too low" opens the message that Claude API requests return once an organization's credit balance is exhausted. In full it reads:

```text
Your credit balance is too low to access the Anthropic API. Please go to Plans & Billing to upgrade or purchase credits.
```

For a Claude Console organization linked to a Claude Max, Ultra, or Team plan, it signals that the included monthly credits are spent and no purchased credits remain. Requests work again after the next monthly credits arrive or after credits are purchased.